"We're on Foundry, so which model do I pick?" asks the developer of a university's course-catalog assistant. She plans to use Claude Opus 5.6 and wants a second model to step in whenever the first declines a student's question.

Client-side fallback provides the second attempt: it is SDK middleware, in beta on the Messages API, that resends a refused request to the next listed model. On Microsoft Foundry, the answer depends on hosting.

Microsoft Foundry (hosted on Anthropic) supports the same twelve models as the Claude API, including Claude Opus 5.6. Microsoft Foundry (hosted on Azure) supports five: Claude Opus 5.5, Claude Opus 5, Claude Sonnet 5.6, Claude Sonnet 5.5 and Claude Haiku 5.5. The Azure list has no Fable model, no Mythos model and no Opus 5.6. If her deployment is hosted on Azure, she can switch to Claude Opus 5.5 and keep the feature.